The `external_key_id` parameter of Update Workspace attaches a customer-managed encryption key to a Workspace, and on Claude Platform on AWS the key is validated against that Workspace at the moment it is attached. As a result, a problem with the key's policy is reported as an error on the update request itself. On that platform the value for an AWS KMS key is the key's ARN.